**Plan Mode in Claude Code**

Plan Mode is the fastest way to handle the first two steps of Claude Code's Explore, Plan, Code, and Commit workflow, namely Explore and Plan. While plan mode is on, Claude can't edit files. It reads files and runs shell commands to explore, and in doing so it gathers information about how it will tackle the implementation.